**A conversation about SDK workers on a self-hosted Claude Managed Agents server**

Priya had been asked to write a worker, the program that executes a session's tool calls, using the SDK rather than the `ant` CLI. She brought her plan to Tomas, who ran the team's self-hosted Claude Managed Agents server.

"Anthropic publishes samples for running the SDK worker inside the sandbox," she said. "I was going to drop one into our per-session container."

"You'll have to change it," Tomas said. "Those samples read the environment key. Our session containers don't have one, so the samples fail to work as written."

"Couldn't I just pass `ANTHROPIC_ENVIRONMENT_KEY` through?"

"No. The server takes that key for any session in the environment. Your container is serving a single session, so it gets the work item's secret, which the server accepts for that session and rejects for the rest. We put it in a file readable only by the container's user and set `ANTHROPIC_WORK_SECRET_FILE` to the path."

Priya made a note, then mentioned that her project still pinned an SDK release from a while back.

"Update it before you build," Tomas said. "The worker in the latest SDK version holds a tool call that needs approval until the approval arrives. If a policy denies a call, that worker never runs it."

"And with my pinned version?"

"A worker built on an earlier version executes each tool call the moment it shows up. It doesn't wait for anyone to approve, so a call that should have been held or blocked would run anyway."

Priya revised her task list to three items: move to the latest SDK version, remove the sample's dependence on the environment key, and authenticate with the work item's secret.